Two engineers on a furniture-delivery tracker want to work in parallel: one on browser automation, the other on the exchange with Claude. They need a boundary between their Python modules.

The tool-call step of Claude's browser use tool (`browser_toolset_20260801`) divides into two parts. The first is a set of handlers, one per member tool (a browser operation like `navigate`, `read_page` or `screenshot`). Handlers wrap the automation and return result content, either text or an image block. Stubs can stand in until the real automation is ready.

The second is a batch processor. It runs a turn's `tool_use` blocks in order, dispatches each to its handler, echoes `toolset_name` on every result and applies the halt rule: after a failure, later calls are answered with an error without being run. The standard agent sampling loop, sending `claude-opus-5-6` the toolset in `tools`, calls that processor.